Eligibility, a request, and Anthropic's approval are all needed to obtain legacy zero data retention (Legacy ZDR) on Microsoft's platform for Claude. Coverage for protected health information (PHI) there is conditional in another way: the service counts as eligible under HIPAA readiness when the customer satisfies the HIPAA readiness requirements set for Microsoft Foundry. Neither arrangement is unconditional on the offering these rules describe, which is Claude in Microsoft Foundry.